A sales estimator at a machine shop has priced a job and the customer wants it in six weeks. She can see the price is sound, but she has no idea whether the floor has room.

The quote-build skill in Anthropic's Claude for Manufacturing plugin covers this with a reference file named `date-and-load.md`. It tells Claude to read the plant's planning or schedule export and answer a single question: "given what is already committed, can this job be delivered by the requested date?" The export supplies the commitments already on the shop, so the estimator's six weeks gets tested against booked work. The plugin is a reference implementation that is not actively maintained, and its README describes scheduled exports, such as a folder of CSVs, as the designed way to feed it data.